**Telling which skills came from an owner, and seeing what a skill contains**

A user in a Claude Team or Enterprise organization who wants to know what a skill holds can click it, which opens a preview of its contents and description. This works for any skill in the list. To learn whether an owner provisioned a skill, the user looks for the visual indicator that sets owner-provisioned skills apart from the other types. Both are on the Customize > Skills page.